AI Fluency for Scientists (beta), a Claude Academy course, recommends a follow-up once Claude has combined datasets: ask in the same chat what to collect next. Its reasoning is that a new view of existing data is most useful when it points to the next piece of research. The prompt reads:

```
What data should I go and collect that would build on what this analysis suggests? Give me three options. For each one, say what question it would answer and what result would surprise you.
```